Reviewing a colleague's pull request for a fitness studio's live workout page, Amara stops at two lines of time arithmetic. She wants to know how long the pass for a video session lasts and whether the numbers match the reference code.

The Next.js examples in the Zoom plugin, a partner-built Claude plugin in Anthropic's knowledge-work-plugins repository, compute the timestamps of the Zoom Video SDK JWT (the signed session token) this way:

```typescript
const iat = Math.floor(Date.now() / 1000) - 30;
const exp = iat + 60 * 60 * 2; // 2 hours
```

`iat`, the issue time, is the current Unix time in seconds minus 30. `exp`, the expiry time, adds `60 * 60 * 2` seconds to `iat`, so the token is valid for 2 hours. The App Router route and the Pages Router handler use identical values, and both fields go into the token's payload.